**First checks when thinking seems to do nothing on the Claude API**

*On call tonight. A request with `thinking` set behaves as though the setting isn't there. Where do I start?*

Begin with the response and establish whether any reasoning happened. Scan `content` for blocks whose `type` is `thinking`, then read `usage.output_tokens_details.thinking_tokens`, which counts the output tokens spent on thinking. An empty block doesn't mean Claude skipped reasoning, because many models default `display` to `"omitted"` and return a signature with no text.

Next, verify the model. The Models API lists the values a model accepts in `capabilities.thinking.types`, so compare that list with the `thinking.type` in your request. With adaptive thinking, a missing block can also be normal: Claude skips thinking on requests it can answer directly, and no effort level guarantees a block.